An impact statement, four outcomes, and fourteen outputs made up the indicator framework that Claude worked through with one advisor, who afterward called it a thought partner, not just a formatter. An indicator framework establishes the metrics by which program outcomes are measured. Staff moving from the label "productivity tool" to "thought partner" happened often enough to be what most surprised Nayid Orozco, who manages the Claude deployment at Prosper Global.